Olu administers Microsoft Entra for a publishing house. A colleague asks him to approve the company's new managed Claude app for iPhones so that editors can start logging in, and he wants to know exactly where that approval is given.

The app is Claude for Intune, the managed version of Claude for iOS for Enterprise plan organizations, and the approval is called admin consent. As a tenant admin, Olu opens this URL in a browser:

```
https://login.microsoftonline.com/{organization}/adminconsent?client_id=bb747f0e-002b-4882-9960-916fe00a2b90
```

He replaces `{organization}` with the tenant ID or the domain; either one works. Then he selects "Accept".

The browser may show a blank page afterwards. This is expected and doesn't mean the consent failed. To be certain, he confirms it in the Microsoft Entra admin center on the Permissions page of the enterprise application "Claude for Intune (Public)".